**What does the Claude browser toolset class let me configure that the desktop one doesn't?**

Three things are specific to the browser toolset, which is in beta in the Python and TypeScript SDKs:

| Python | TypeScript | Purpose |
| --- | --- | --- |
| `url_policy` | `urlPolicy` | Your URL policy, called by the SDK before each `navigate` to a URL |
| `file_policy` | `filePolicy` | Upload roots and download path exposure |
| `_browser_state` method | `browserState` | The state report |

Notice that Python supplies the state report as a method, while TypeScript names it `browserState`. The computer toolset class has none of the three. Keep in mind that the URL policy sees only `navigate` calls, not link clicks, redirects or the requests a page makes.